The developer of a chemistry homework tutor wants a declined question to be resent automatically to another Claude model. Before she writes any code, she needs to know whether the models in her configuration file qualify. The file names `claude-sonnet-5-6` and `claude-haiku-5-5`.

What fits is client-side fallback, the beta SDK middleware on Claude Platform that retries a refused request on models from a list she provides. Both of her models are supported. The full set has twelve models:

- Fable: `claude-fable-5-2`, `claude-fable-5-1`, `claude-fable-5`
- Mythos: `claude-mythos-5-2`, `claude-mythos-5-1`, `claude-mythos-5`
- Opus: `claude-opus-5-6`, `claude-opus-5-5`, `claude-opus-5`
- Sonnet: `claude-sonnet-5-6`, `claude-sonnet-5-5`
- Haiku: `claude-haiku-5-5`

She can compare any model ID that she adds later with these twelve strings.